The office manager of a busy plumbing supply business worries that a month with hundreds of invoices will be only partly read from Zoho Books. In the month-end-prep skill of Anthropic's Small Business plugin, the register for a Zoho Books ledger is three document lists. `list_invoices` takes `date_start` and `date_end`, `per_page` up to 200, and a `status` filter for `paid`, `unpaid`, `overdue`, `draft` and `void`. `list_expenses`, with the same date parameters, returns money spent, coded to an `account_name`, with `vendor_name` and `status`. `list_purchase_orders` for the month shows open commitments to vendors. Documents in `draft` or `void` are left out of the close. Claude keeps paging until `page_context.has_more_page` is false, because, in the skill's words, "a single page is not the month."